**Heap memory mode and logging at Zoom Video SDK for Linux startup**

Heap mode is the memory choice for all raw data in the Zoom plugin's initialization example for the Zoom Video SDK for Linux: `videoRawDataMemoryMode`, `shareRawDataMemoryMode` and `audioRawDataMemoryMode` are each assigned `ZoomVideoSDKRawDataMemoryModeHeap`. Logging is switched on with `enableLog = true` alongside a log file prefix, and the domain is `"https://zoom.us"`. All of these values are fields of one structure, `ZoomVideoSDKInitParams`.

```cpp
init_params.videoRawDataMemoryMode = ZoomVideoSDKRawDataMemoryModeHeap;
init_params.shareRawDataMemoryMode = ZoomVideoSDKRawDataMemoryModeHeap;
init_params.audioRawDataMemoryMode = ZoomVideoSDKRawDataMemoryModeHeap;
init_params.enableLog = true;
init_params.logFilePrefix = "bot";
init_params.domain = "https://zoom.us";
```